**Archive Session Thread with curl on Claude Platform on AWS**

Archive Session Thread, a Managed Agents beta endpoint, archives an execution thread within a session. On Claude Platform on AWS the request goes to a regional host and is signed with AWS credentials:

```bash
curl https://aws-external-anthropic.$AWS_REGION.api.aws/v1/sessions/$SESSION_ID/threads/$THREAD_ID/archive \
    -X POST \
    -H 'anthropic-version: 2026-10-21' \
    -H 'anthropic-beta: managed-agents-2026-04-01' \
    --aws-sigv4 "aws:amz:$AWS_REGION:aws-external-anthropic" \
    --user "$AWS_ACCESS_KEY_ID:$AWS_SECRET_ACCESS_KEY" \
    -H "x-amz-security-token: $AWS_SESSION_TOKEN" \
    -H "anthropic-workspace-id: $ANTHROPIC_AWS_WORKSPACE_ID"
```

`AWS_REGION` appears twice, once in the host name and once in the `--aws-sigv4` value.